**Active and idle periods of a workflow run**

Background work started by a Managed Agents session's agent (Claude API, beta), known as a workflow run, can alternate between executing and sitting idle. A client should not assume that the first status reported is the executing one, since a run may start idle. Nor does a run have to resume before finishing: an idle run can reach `workflow_run.status_ended` with no running event in between. Every entry into idleness, for any reason, is reported as `workflow_run.status_idle`, while the start of execution and each resumption are reported as `workflow_run.status_running`.